An information security officer, reading about a Korean retailer that opened a chat assistant to outside suppliers, asks which safeguards came ready-made. The retailer is Lotte Homeshopping, whose assistant Moni runs on Claude deployed through Sendbird, a messaging platform. Oh Ju-young of Lotte Homeshopping addressed the point in Anthropic's case study: "Unlike other AI services, Sendbird comes with built-in features like two-factor authentication and message filtering by default, allowing us to seamlessly implement the service while meeting the high-security standards required by a large enterprise like ours." The two features named belong to Sendbird and were there by default. The contrast with other AI services is Oh Ju-young's claim.